**Verifier side here. At what URL should I expect the public keys for agent tokens from a self-hosted Claude Managed Agents deployment?**

Read the URL from the issuer's discovery document. By default, it gives `<issuer>/.well-known/jwks.json`, where `<issuer>` is the `agent_identity.issuer` value that appears as the tokens' `iss` claim. An issuer of `https://agents.example.com` therefore yields `https://agents.example.com/.well-known/jwks.json`.

The operator can change that URL with `agent_identity.jwks_uri` (`CMA_AGENT_IDENTITY__JWKS_URI`). The override is meant only for a key set hosted somewhere other than under the issuer URL. An operator who sets it must give the same value to `export-issuer` too, and after each key change must update the key set at every URL that serves the keys.